"We have no parent company, so whose limit are we hitting?" asks one of the two founders of a recipe app. Their reporting script and their dashboard use separate keys, and both were throttled in the same minute with a message about a parent organization.

The founders have a standalone Claude Console organization, meaning one with no parent organization above it. The Compliance API on Claude Platform normally counts 600 requests per minute for each parent organization. With no parent, that 600-request budget applies to the standalone organization itself and is shared across its Admin API keys.

The script and the dashboard are therefore counted together. Once their combined calls to `/v1/compliance/*` pass 600 in a 1-minute window, a 429 comes back. Each tool then waits the seconds given in `retry-after` before resending.